**My story-writing app has a "keep going" button that extends whatever Claude last wrote. It used to send the draft back as the assistant's unfinished message. What should it send now?**

Send a user message that includes the final text of the earlier response. For example:

```text
Your previous response was interrupted and ended with `[previous_response]`. Continue from where you left off.
```

Replace `[previous_response]` with the last text that Claude produced. The same approach works for finishing partial completions, resuming interrupted responses, and extending a generation from where it ended. Your old method was a prefill, a partial assistant message in the last turn for Claude to continue. Claude 4.6 and later models and Claude Mythos Preview answer that with a 400 error, while earlier Claude models still accept it.